**The handler for organization webhook deliveries**

An organization webhook handler is the code behind the URL where Anthropic sends events about your organization, a beta feature of the Claude API. It has four jobs. It verifies the delivery's signature with the endpoint's signing secret before trusting the event. It returns a `2xx` status, any one of them, within 5 seconds. It deduplicates on the event `id`, since the same event can be delivered more than once. Finally, it leaves slow work until after the response has gone out.